Perhaps your Claude Console email is already registered in your own product, which makes it unsuitable for a new-user test of the **Continue with Claude** dialog box (beta). A different Claude account can run the test. Go to the OAuth app's **Settings** tab, find the connector under **Connectors**, and open the row's menu. The item **Copy test link** supplies a link that you then open as the other account. When the Console account does suit the test, the row's **Test sign-in** control opens the page directly.